**Q: Smallest file layout for a Claude Code mod to try things out?**

One directory with two subdirectories and three files. Name the directory after your mod, for example `gallery`, and create `.claude-plugin` and `hooks` inside it:

- `gallery/.claude-plugin/plugin.json` is the manifest, with fields such as the mod's name and version.
- `gallery/hooks/hooks.json` names the entry point.
- `gallery/hooks/register.js` holds the code.

The hooks file connects to the code by listing it as a module:

```json
{
  "modules": ["./register.js"]
}
```

With those three files saved, run `claude --plugin-dir ./gallery` from the directory that holds `gallery` to start Claude Code with the mod.